Deep-subset matching, as used by the Anthropic SDK accumulator fixtures, compares an expected message with the one accumulated from a stream, and it treats values by kind. For an expected object, every key must be present in the actual value and match recursively. An expected array needs the same length as the actual array and is matched element-wise. An expected scalar must equal the actual value.